The `label_name` field holds the name of a Microsoft Purview sensitivity label as it is stored in the uploaded file. It can appear on entries in the `labels` array of `purview_sensitivity_labels`, which Anthropic's Compliance API returns in beta for Claude Enterprise organizations. File metadata and chat messages can return `label_name`; the Activity Feed doesn't. Files uploaded before December 9, 2026, have no `label_name`, and some newer files don't store one.